**Q: One of my MCP tools takes screenshots and another produces speech clips. What should the content objects look like?**

Use the `image` content type for the screenshots and the `audio` content type for the speech. The tool-design reference of the `build-mcp-server` skill (`mcp-server-dev` plugin, anthropics/claude-plugins-official) gives these shapes:

```
{ type: "image", data: base64, mimeType }
{ type: "audio", data: base64, mimeType }
```

The two differ only in the `type` value. Each carries its payload as base64 in `data`, together with a `mimeType`. According to the reference, `image` is for screenshots, charts and diagrams, and `audio` is for TTS (text-to-speech) output and recordings. Both are alternatives to `text`, the default content type for an MCP tool result.